Raising spend from $3.85 USD to $6.10 USD per research task lifted the score from 60.2% to 62.5% in Anthropic's tests, a gain of 2.3 points whose 95% interval runs from 1.3 to 3.3. The middle step cost $4.77 USD and reached 62.1%. Those three points are the `low`, `high` and `medium` effort settings, respectively, of Claude Fable 5.1, measured over the 44 DeepResearch Bench II tasks that all settings answered and that received a full grade.